**Q: My understanding is that the Rippit plugin just streams all my records into Claude's context window so Claude can process them one by one. Have I got that right?**

No, the bulk work happens on Rippit's side. The context window is the material Claude holds within a conversation, and Rippit, a data platform plugin in the Claude marketplace, keeps bulk analysis out of it. Claude describes the task a single time, and Rippit then applies that task to every record in the dataset. For example, if the job is tagging lost deals by the reason each customer gave, Claude states the tagging task once and Rippit runs it over all the deals. According to Rippit's listing, this arrangement keeps large jobs fast and affordable.